**Timeline: from "find companies like [X]" to a team segment in Common Room**

This sequence traces one session under the prospect skill of the partner-built Common Room plugin, following the instructions that it gives Claude.

**The request arrives.** A seller asks for companies resembling a reference company. The search for that company has a set order: Common Room first, then Prospector if the company isn't in Common Room, and the web only when Prospector returns nothing. The Prospector lookup requests `description`, `employees`, `revenueRange`, `subIndustry`, `technologies` and `location`.

**Before the search runs.** Five attributes of the reference company become proposed filters: industry, employee range, tech stack, funding stage and geography. The seller confirms which of them matter.

**After the results appear.** Claude offers next steps: saving to Common Room and a segment, drafting outreach for the top 3–5, running a full account brief, refining the criteria or formatting the list as CSV. The seller chooses to save and approves the records.

**Records are created.** Each approved company or contact goes through `commonroom_create_object`. The call carries `prospectorCompanyId` or `prospectorContactId`, and with that ID the name, domain, title and firmographics fill in.

**The seller asks for a team segment.** Claude has several things to ask first: the teams it is for, the owner field that matches records to reps, and whether the segment should be pinned to each assignee's Home and to their "My segments". The tool needs an answer to both pinning questions.

**The segment is configured.** Claude sets four values, `personaIds`, `assignment`, `addToHome` and `addToMySegments`, and the session's save step ends with a report of the outcome.